Requiring a user's approval before a Claude API agent contacts the outside world depends on recognizing the action when the tool call arrives. A call like `bash -c "curl -X POST ..."` is an opaque command string to the harness, the code that handles Claude's tool calls, so putting a confirmation step in front of it is difficult. Mail sent through a tool built for that purpose is easy to gate, and a dedicated `send_email` tool is the example.